An empty plan after the configuration is updated and a working destroy are the two results that a state-migrating pull request to the Anthropic Terraform provider has to demonstrate, through a test or through described Terraform runs. The starting point is state in the form the base-branch provider writes, and a checked-in test has to exercise the migration on it. Remaining user work, for example a configuration edit or a `moved` block, must be described in wording fit for the release notes. These demands come from the repository's review instructions, REVIEW.md.